Repository preparation on a Claude Code self-hosted runner depends on a git credential that the git host accepts. If the host rejects the credential, or you didn't configure one, the runner retries a few times. It then fails repository preparation when the repository is the one the session pushes results to. A repository that the session only reads from is handled differently, and in some cases the runner skips it instead. Self-hosted environments are in public beta on Team and Enterprise plans.